A new analyst at an insurance broker cannot tell how two tables connect, and half the meeting notes he reads are acronyms. His lead wants both kinds of knowledge written into the skill that gives Claude context on the company's data.

The skill template in the data-context-extractor skill, from the data plugin in Anthropic's anthropics/knowledge-work-plugins repository, has a place for each. Entity Disambiguation includes a list of relationships, giving every pair of entities a relationship type and a join key:

```markdown
- [ENTITY_1] → [ENTITY_2]: [RELATIONSHIP_TYPE] (join on [JOIN_KEY])
```

Business Terminology follows as a three-column table. Notes hold context or gotchas, and acronym rows give the full name with an explanation:

```markdown
| Term | Definition | Notes |
|---|---|---|
| [TERM_1] | [DEFINITION] | [CONTEXT/GOTCHA] |
| [ACRONYM] | [FULL_NAME] - [EXPLANATION] | |
```

The lead fills in one line per join and one row per term or acronym.